**Worked example: installing OpenShell and creating the agent and environment**

Suppose a developer is setting up the OpenShell quickstart for Claude Managed Agents, from anthropics/claude-quickstarts, and `openshell --version` prints a `0.0.x` release. That release has a different CLI and will not work; the quickstart needs `0.1.x`. The developer installs v0.1.2:

```sh
curl -LsSf https://raw.githubusercontent.com/NVIDIA/OpenShell/v0.1.2/install.sh | OPENSHELL_VERSION=v0.1.2 sh
```

Had the version already been `0.1.x`, the install could have been skipped. Next comes the gateway, the local OpenShell service that creates sandboxes:

```sh
openshell --version      # openshell 0.1.2
openshell sandbox list   # "No sandboxes found." and exit 0
```

The message "No sandboxes found." with exit code 0 is the healthy result on a fresh install. The developer does not rely on `openshell status`, which exits 0 even when no gateway is configured.

With the gateway working, the developer creates the Managed Agents resources from the quickstart's own directory, `managed-agents/self-hosted-sandboxes/openshell`:

```sh
ant apply --dry-run .    # shows the plan
ant apply --yes .        # creates both, writes claude-lock.json
```

The output lists `./environments/self-hosted.yaml` and `./agents/openshell-demo.md` as `created`. A later run reports `Everything is up to date`.

Two precautions follow from the fact that `ant apply` walks the directory it is given. The command is never run from the parent directory. The quickstart directory must also never gain a file named `skill.md` or `SKILL.md`, because `ant apply .` would then treat the whole directory as one skill resource and stop finding the agent and the environment.